Ingrid, a site reliability engineer, is surprised to see that a Claude session invoked a Lambda function. She believed she had shut off anything that runs code.

Her team's sessions call AWS through Claude Code's self-hosted Agent Proxy, using an `aws_credentials` entry that runs as the proxy's own identity. She had set this environment variable, which lists the types of cloud call to block:

```
SELF_HOSTED_AGENT_PROXY_BLOCK_DANGEROUS_CLOUD_CALLS=secrets,credentials,compute,storage
```

The list omits `read-only`. Without that type, some calls that manage VMs or deploy or run code stay unblocked, such as Lambda calls and most ECS calls.

Adding `read-only`, or setting `all`, and restarting the proxy limits sessions' calls as the AWS identity to S3 reads on a bucket's or access point's own host. If sessions must write or call other AWS services, Ingrid omits `read-only`. Either way the blocks are best effort, so the identity's AWS permissions remain the limit.